**MCP, Skills, memory stores: I keep seeing these with Claude. What's the difference?**

All three are ways the Claude Platform lets you extend and customize what Claude can do, and each adds something different.

The Model Context Protocol (MCP) is the open standard for AI integrations, and it connects Claude to your tools and data. Skills teach Claude your expertise, procedures and best practices; they come pre-built or can be customized. Memory stores let agents remember across sessions, with the memory files kept on your own infrastructure.

Put briefly, MCP supplies connections, Skills supply know-how, and memory stores supply recall from one session to the next.